Two features share Claude Sonnet 5 at a ticketing startup: a one-line seat-view blurb shown during checkout, and a coding agent that reworks the refund service. Buyers find the blurb slow, and nobody wants the agent weakened to fix it.

Effort is chosen for each request through `output_config.effort` in the Messages API, so the two jobs need not match. It sets how many tokens Claude spends. Simple or speed-sensitive work like the blurb suits `low`, which can significantly cut response time and cost. Agentic coding and complex reasoning benefit from higher levels. On Claude Sonnet 5, `high` is the default on the Claude API, and `xhigh` is meant for the hardest coding and agentic tasks.

How much a level changes results depends on the task type. The team should evaluate real blurbs and real refactoring jobs at the candidate levels before deploying.